**Telling project IDs from document IDs in Claude compliance activities**

A value like "claude_proj_doc_01HX..." in a Claude Compliance API activity refers to a document in a Claude project, whereas a value like "claude_proj_01HX..." refers to the project itself. Both are tagged IDs that appear in records from `GET /v1/compliance/activities`. The form containing `doc` belongs in the `claude_project_document_id` field, and the form without it belongs in `claude_project_id`.